**I learned not to trust "sent" in Claude Code agent teams, since messages sometimes never reached the teammate. Is there any way to tell now?**

Yes. Your distrust fits versions before v2.1.224, when Claude Code reported a message as sent even if writing it to the teammate's mailbox file had failed. From v2.1.224, a failed inbox write returns an error that names the recipient:

```text
Failed to write to researcher's inbox — nothing was sent. Try again, or message the lead.
```

Here `researcher` is the teammate who received nothing. The error shows up in the sending agent's tool result, with no banner in your terminal, so check there when a message seems lost. Its wording tells Claude to try again, and a retry clears the failure when the cause was contention for the inbox lock.